**Q: I saw something called mgdb in the Claude marketplace. What is it, and can Claude change anything in it?**

mgdb is a plugin in the Claude marketplace, and its listing is titled "mgdb: metagenomic database." The database behind it holds proteins from genomes and metagenomes in public sequence archives, and the listing describes its purpose as "Explore proteins and genomes from public archives." Claude's access is read-only, so it can look records up and search them but cannot modify the database. The plugin is in beta and is added with the "Add to Claude" button on its marketplace page.